**Running a skill that the `skills` list omits (Claude Agent SDK)**

A user-invocable skill left out of the `skills` option can still be run by you in a Claude Agent SDK session, because running a command by name doesn't depend on that option. One condition applies to history-based commands such as `/compact`: the conversation must already contain messages. The mechanism is called dispatch, and it consists of beginning the prompt with `/<name>`, as in this Python example with a `security-check` skill:

```python
import asyncio
from claude_agent_sdk import query, ClaudeAgentOptions


async def main():
    options = ClaudeAgentOptions(skills=["pdf", "docx"])
    async for message in query(prompt="/security-check", options=options):
        print(message)


asyncio.run(main())
```